**Code review: a spend cap request for a Claude apps gateway**

The change under review was meant to cap each member of the `contractors` group at $100 per day through the gateway's admin endpoint, `/v1/organizations/spend_limits`. The submitted body was:

```json
{"scope": {"type": "user", "user_id": "contractors"}, "amount": "100", "period": "daily"}
```

**Scope.** The `user` type targets a single developer, and `scope.user_id` expects that developer's OpenID Connect `sub`, the stable ID from the identity provider. A group name belongs in `scope.rbac_group_id` with the type `rbac_group`. Anthropic's public `POST` is user-only today, but the gateway accepts `user`, `rbac_group`, and `organization`.

**Amount.** The value is a whole-number string of USD cents, so `"100"` means $1. One hundred dollars is `"10000"`. If this cap is loosened later, use `null` for unlimited; `"0"` would block every request.

**Period.** `daily` is valid, along with `weekly` and `monthly`. A scope holds one cap per period, and each cap is enforced independently, so going over any one of them blocks the developer.

The corrected body:

```json
{"scope": {"type": "rbac_group", "rbac_group_id": "contractors"}, "amount": "10000", "period": "daily"}
```

This daily cap layers on top of the existing org-wide default of $500 per month, which was created with:

```bash
curl -sS https://claude-gateway.internal.example.com/v1/organizations/spend_limits \
  -H "x-api-key: $GATEWAY_ADMIN_WRITE_KEY" \
  -H "Content-Type: application/json" \
  -d '{"scope": {"type": "organization"}, "amount": "50000", "period": "monthly"}'
```

Since the two caps cover different periods, a contractor is blocked on passing either one.